Before signing off on an airline's crew-scheduling assistant, a cluster administrator has two questions about the daily job that refreshes its certificate. Does the job need credentials for Anthropic, and will pods have to be restarted afterward?

The answer to both is no for an MCP tunnel on Claude Platform (research preview) installed through the Anthropic Helm chart with programmatic access. The chart's `-cert-renew` CronJob works locally. It signs a fresh server certificate using the certificate authority (CA) already stored in the Kubernetes Secret, and it makes no API calls. The only permissions it needs are the Kubernetes RBAC that the chart grants.

The proxy then hot-reloads the new certificate from the Secret mount, so the Deployment needs no restart. The administrator still has to monitor expiry and confirm that each renewal finishes. Without programmatic access, this job doesn't exist.